**What exact string gets hashed to check `x-zm-signature` on a Zoom webhook?**

The message has the form `v0:{timestamp}:{body}`, with the timestamp taken from the `x-zm-request-timestamp` header. Hash that message with HMAC-SHA256 using your webhook secret, output a hex digest, prepend `v0=` and compare the result with the `x-zm-signature` header. The webhook server example in the Zoom plugin (Anthropic's knowledge-work-plugins repository) supplies the body as `JSON.stringify(req.body)`. In its code, `signature` and `timestamp` hold the two header values and `WEBHOOK_SECRET_TOKEN` holds the secret:

```javascript
const message = `v0:${timestamp}:${JSON.stringify(req.body)}`;

const hashForVerify = crypto
  .createHmac('sha256', WEBHOOK_SECRET_TOKEN)
  .update(message)
  .digest('hex');

const computedSignature = `v0=${hashForVerify}`;

return signature === computedSignature;
```